**How to find, delete and recover cloud recordings with the Zoom Meetings API**

These steps use the Cloud Recording endpoints listed in the Meetings reference of the partner-built Zoom plugin (GitHub repository anthropics/knowledge-work-plugins). That reference gives `https://api.zoom.us/v2` as the base URL and names https://developers.zoom.us/api-hub/meetings/methods/endpoints.json as the canonical OpenAPI JSON. Names in parentheses are operation IDs, the identifiers that the inventory lists for each endpoint.

**1. Find the recordings.** The first call lists all recordings by user ID (`recordingsList`). The second gets the recordings of one meeting (`recordingGet`).

```
GET /users/{userId}/recordings
GET /meetings/{meetingId}/recordings
```

**2. Delete what is no longer wanted.** The shorter path deletes meeting or webinar recordings (`recordingDelete`). Adding a recording ID narrows the request to a single recording file (`recordingDeleteOne`).

```
DELETE /meetings/{meetingId}/recordings
DELETE /meetings/{meetingId}/recordings/{recordingId}
```

**3. Recover recordings.** Recovery uses PUT on a `status` path. To recover one recording, call `recordingStatusUpdateOne` with the meeting ID and recording ID. To recover meeting recordings, call `recordingStatusUpdate`, and note that its placeholder is the meeting UUID.

```
PUT /meetings/{meetingId}/recordings/{recordingId}/status
PUT /meetings/{meetingUUID}/recordings/status
```

**4. Handle the transcript through its own path.** The transcript endpoints are also tagged Cloud Recording, but their path has no `recordings` segment. GET retrieves a meeting transcript (`GetMeetingTranscript`), and DELETE removes a meeting or webinar transcript (`DeleteMeetingTranscript`).

```
GET /meetings/{meetingId}/transcript
DELETE /meetings/{meetingId}/transcript
```